**Switching to bedrock-runtime: do we lose any compaction models?**

*We use several Claude models with threshold compaction on Amazon Bedrock and are considering bedrock-runtime. Will everything carry over?*

Everything except Claude Mythos 5, which is listed for Amazon Bedrock but not for Amazon Bedrock (bedrock-runtime). On bedrock-runtime, threshold compaction (automatic summarization once input tokens reach a trigger) is in beta through the Messages API for:

- Claude Opus 5.6, 5.5, 5, 4.8, 4.7 and 4.6
- Claude Sonnet 5.6, 5.5, 5 and 4.6
- Claude Haiku 5.5
- Claude Fable 5.2, 5.1 and 5
- Claude Mythos 5.2 and 5.1

If a Mythos workload needs compaction after the move, the listed choices on bedrock-runtime are Claude Mythos 5.2 and Claude Mythos 5.1.